**Lab exercise: reprice one month of Claude Opus 4.6 traffic in Python**

A support bot on Claude Opus 4.6 consumed 40 million tokens (MTok) of uncached input, 200 MTok of prompt cache reads, and 10 MTok of output, all outside the Batch API. This script applies four models' base prices to those counts. A cache read is billed as a share of base input price, and the share is stored per model.

```python
# name: (input $/MTok, output $/MTok, cache read share of input)
prices = {
    "Claude Opus 4.6":   (5, 25, 0.10),
    "Claude Opus 5.6":   (4, 20, 0.05),
    "Claude Fable 5.2":  (8, 40, 0.025),
    "Claude Sonnet 5.6": (2, 10, 0.05),
}
for name, (inp, out, share) in prices.items():
    print(name, 40 * inp + 200 * inp * share + 10 * out)
```

The totals are $550, $400, $760, and $200, in that order.

Points to notice:

1. Ten percent of $5 gives the $0.50 cache read price of Claude Opus 4.6. The 5% share also applies to Claude Opus 5.5 and Sonnet 5.5, and the 2.5% share to Claude Mythos 5.2, Fable 5.1, and Mythos 5.1.
2. Claude Fable 5.2 has the highest base price in the current lineup, yet its reads work out to $0.20 per MTok, equal to Claude Opus 5.6.
3. Claude Haiku 5.5 is omitted because its $0.10 / $0.50 figure is a "from" price.

The script has limits. It leaves out cache writes, which on Claude Opus 4.6 cost $6.25 per MTok (5-minute) or $10 (1-hour), and the 50% Batch API discount on input and output. It also holds token counts fixed, although the tokenizer changed with Claude Opus 4.7. Default effort on the Claude API differs too: `high` on Claude Opus 4.6 and Fable 5.2, `medium` on Opus 5.6, Sonnet 5.6, and Haiku 5.5.